The `aws bedrock` trusted access program commands carry a company through becoming an Enterprise Frontier Safeguards (EFS) platform on Amazon Bedrock, one that offers EFS to the end customers it serves Claude to. Each of them takes `--region us-east-1`. The sequence has four stages:

1. Apply.
2. Wait until Anthropic approves the application.
3. Turn off EFS and Enterprise Data Controls for the AWS account, a change that could also end the account's zero data retention.
4. Enroll the account in `anthropic-efs-platform`.